Rust's `verify()`, Go's `Unwrap()` and the `unwrap()` of the other Anthropic SDKs are names for one helper. It checks the signature of a Claude Managed Agents (beta) webhook and parses the event in a single step. The C# SDK is the exception and isn't covered by this helper. An invalid signature makes the helper report an error, and so does a payload more than 5 minutes old. Retries still pass the age check, since Anthropic regenerates the `webhook-timestamp` header for each one.